`files[]` on `POST /v1/organizations/plugins`, the create call of the Claude Enterprise Plugins API, accepts one multipart part per file. Each part's file name sets that file's path within the plugin, so the manifest must be sent as `.claude-plugin/plugin.json`. Sent under its base name alone, as `plugin.json`, the manifest is not found. Where a file's path cannot be set, upload the plugin as one archive instead.